When Claude keeps missing an instruction in Claude Code, work out why before reaching for capitals. If the line is buried in a long file, shorten the file. If the rule allows no exceptions, convert it into a hook or a deny rule so that Claude Code enforces it rather than the model. Marking it IMPORTANT or writing it in ALL CAPS sometimes helped older models; with current models plain wording is followed, and heavy emphasis tends to cause the rule to be applied too broadly.